The request header `anthropic-workspace-id` holds the workspace ID on a Claude API call. It needs to be set when the API key is a personal key or a service account key that is scoped to the organization. Developers working in C# can make this workspace selection for an individual call, because the Anthropic C# SDK provides a per-request option for it.